Leak reports at a municipal water utility are triaged by Claude Managed Agents sessions, and a small server receives Anthropic's notifications when a session needs a dispatcher. After a botched network change, those notifications stop for two days. The engineer repairs the server and expects the backlog to pour in.

It will not. Anthropic auto-disables a Managed Agents webhook endpoint for one of three reasons: a `3xx` response, a URL that resolves to a non-public IP, or continuous failure over a sustained period. The endpoint's `disabled_reason` says which one applied. All three can be reversed from the Console, where endpoints are managed under Manage -> Webhooks. Re-enabling restores future deliveries only, because events emitted while the endpoint was disabled are not replayed. To find what happened during those two days, the engineer lists or fetches the sessions and updates the dispatch board from their current state.